**Do the Claude Sonnet 5 and Claude Opus 4.8 prompting guides overlap?**

*We're leaving Claude Sonnet 4.6 and will use both Claude Sonnet 5 and Claude Opus 4.8. Are the prompting topics the same for the two?*

The topic lists nearly match. Anthropic's "Prompting Claude Sonnet 5" describes differences from Claude Sonnet 4.6 in response length, effort and thinking-depth calibration, tool use triggering, literal instruction following, and design and frontend defaults. "Prompting Claude Opus 4.8" addresses those same five topics and adds a sixth, subagent control. They are still two separate guides, so read each for its own model. Treat a technique that names one of these models as measured on that model, and test it against your own evaluations before applying it to the other.